Under "Confirm Event/State Handling", the Meeting SDK Unreal 5-Minute Preflight Runbook in the Zoom plugin of Anthropic's knowledge-work-plugins repository gives three instructions. Meeting/session state changes should be correlated with participant identity and role. Reconnect and waiting-room transitions should be handled explicitly. Callback, promise and event handlers should be kept idempotent, meaning that running one again has no further effect, so that duplicate actions are avoided.